Ambral, Anything, Carta Healthcare, HumanLayer, and Vulcan Technologies are five companies whose founder stories Anthropic features in its guide to building an AI-native startup. The list is not exhaustive, since further companies also appear. The guide that gathers these stories is "The founder's playbook," dated May 14, 2026.